**Porting note: moving a Java request to the beta endpoint for Claude Fable 5.2 fallbacks**

Suppose a service builds its requests on the non-beta path of the Claude Java SDK, sending a document and an instruction like this:

```java
.addUserMessageOfContentBlockParams(List.of(
    ContentBlockParam.ofDocument(doc),   // doc is a DocumentBlockParam
    ContentBlockParam.ofText(TextBlockParam.builder().text("Summarize this").build())))
```

The team now writes a new code path for `claude-fable-5-2`. New code for that model should include the server-side `fallbacks` parameter by default, because refusal fallbacks are opt-in and a refused request without them simply stops. The parameter requires the beta header `server-side-fallback-2026-07-01` and works on the beta messages call, so the port involves four changes.

- **Import.** Use `com.anthropic.models.beta.messages.MessageCreateParams` and call `client.beta().messages()`.
- **Beta flag.** Add `.addBeta(AnthropicBeta.SERVER_SIDE_FALLBACK_2026_07_01)`.
- **Fallbacks.** Call `.fallbacksDefault()`, or list the models yourself with `.fallbacksOfFallbackParams(List.of(BetaFallbackParam.builder().model(Model.CLAUDE_OPUS_4_8).build()))`.
- **Content blocks.** Leave the method name alone and change the items. The beta builder still exposes `.addUserMessageOfContentBlockParams(...)`, and `addUserMessageOfBetaContentBlockParams` is not its name. The list must hold `BetaContentBlockParam` values in place of `ContentBlockParam` values.

A beta request carrying an image shows the finished shape:

```java
MessageCreateParams params = MessageCreateParams.builder()   // beta class
    .model("claude-fable-5-2")
    .maxTokens(16000L)
    .fallbacksDefault()
    .addBeta(AnthropicBeta.SERVER_SIDE_FALLBACK_2026_07_01)
    .addUserMessageOfContentBlockParams(List.of(
        BetaContentBlockParam.ofImage(
            BetaImageBlockParam.builder()
                // image fields
                .build())))
    .build();
```